Returning an error status for an event that your AI security server doesn't understand is risky in Inference hooks (Claude Enterprise only). Anthropic treats the error as a webhook failure, and when failures are sustained the circuit breaker trips and enforcement halts. Because the request needs a verdict regardless, the right reply is HTTP 200 with this body:

```json
{"action": "allow"}
```

Use it whenever a frame's top-level `type` holds a value that the server doesn't recognize.